**The `/healthz` output of our Claude Code self-hosted orchestrator has `scm_connector_connected` and `scm_connector` set to null. Did we miss a setup step?**

You missed nothing. Both fields are `null` when `--scm-connector-host` isn't set, and unset is what you want. The SCM connector, a WebSocket link designed to let hosted pre-session flows reach a GitHub Enterprise Server host inside your network, isn't available, so leave its flags alone. If you set the host flag, the connection doesn't open and the orchestrator keeps retrying, though runners still start.

With the connector configured, the orchestrator in a self-hosted environment (public beta on Team and Enterprise plans) reports `scm_connector_connected` plus a `scm_connector` object holding `connected`, `last_connected_at`, `last_error`, `reconnects`, and `requests_forwarded`.